Test engineer Adaeze needs a realistic stand-in reply for her unit tests. Her team's code looks up details of stored files through the Claude API, and the tests should run without network calls. So far she has been guessing at key names and value formats.

The call being mocked is the Files API's Get File Metadata endpoint, `GET /v1/files/{file_id}`, which returns a `FileMetadata` object. Its example 200 response makes a good fixture:

```json
{
  "id": "file_011CNha8iCJcU1wXNR6q4V8w",
  "created_at": "2025-04-15T18:37:24.100435Z",
  "filename": "document.pdf",
  "mime_type": "application/pdf",
  "size_bytes": 102400,
  "type": "file",
  "downloadable": false,
  "expires_at": "2025-05-15T18:37:24.100435Z"
}
```

From it, Adaeze sees that `size_bytes` is a number (102400), `downloadable` is a boolean (`false` here), `type` is the string `"file"`, and both timestamps are strings with fractional seconds and a trailing `Z`. The example describes a PDF named `document.pdf`.